**Why does my report contain the same passage twice after a fallback?**

*Resumable Messages, Claude API. The first model refused halfway, another took over, and now the intro appears before and after the `fallback` block. Bug?*

This is expected in the Resumable Messages beta (header `resumption-2026-10-08`). The `fallback` block marks where another model takes over a refused turn. That model sees text from the refused output only if a tool result follows the text. Any other text it starts again after the `fallback` block, so the turn ends up holding an earlier copy from the model that refused as well as the restarted text. Your intro evidently had no tool result after it. Hide the earlier copy from your display and leave it in `messages`.